**I picked a voice for Claude the first time I tried voice mode and now I'd like a different one. I'm on desktop. Can I hear the options before committing?**

You can. Claude's voice mode offers several voices when you first start it, and the choice can be changed later. On the web and in Claude Desktop, open Settings > Capabilities and scroll down to Voice settings. If Voice doesn't appear there, look in Settings > General. Clicking a voice option plays a preview, and a second click on it stops the preview. Select the one you prefer from the options. Each language has its own voices, so the choices depend on the language you use.